A dog-grooming salon's booking bot works on some runs and crashes on others. Its Python code grabs `response.content[0]` from Claude's reply and reads `.name`, assuming the first item is always the booking call.

On the Claude Messages API, a response is an array of content blocks, and text blocks might come before the `tool_use` block, the one that carries a tool call. Position is therefore unreliable, and the fix is to search by block type. With `response` returned by `client.messages.create` in the Anthropic Python SDK:

```python
tool_use = next(block for block in response.content if block.type == "tool_use")
print(tool_use.name)
print(tool_use.input)
print(tool_use.id)
```

The expression skips any leading text. The bot then uses `tool_use.name` and `tool_use.input` to make the booking and keeps `tool_use.id` for the `tool_result` it sends back.